**I figured revoking a Claude API key would just give me an empty success response. Is there anything in the body worth parsing?**

There is a body. The Revoke API Key endpoint (`POST /v1/organizations/api_keys/{api_key_id}/revoke`, beta organization section of the Claude API) returns a `BetaAPIKey` object that describes the key. The reference's example 200 response has these eleven top-level fields:

- `id`
- `created_at`
- `created_by`
- `expires_at`
- `key_type`
- `name`
- `partial_key_hint`
- `principal`
- `scope`
- `status`
- `type`

In that example `type` is `"api_key"`, `id` is `"apikey_01BcDeFgHjKmNpQrStUvWxYz"` and `name` is `"Developer Key"`. The call that produces this response turns the key off for good.